**Renaming an environment**

An environment in the Claude API can be given a new name after creation, provided the new text has a length from 1 to 256. An empty string is below the minimum and so falls outside the allowed range. A body that does nothing except rename the environment looks like this:

```json
{"name": "python-data-analysis"}
```

The field that does the renaming is `name`, sent to the beta Update Environment method at `POST /v1/environments/{environment_id}`.